**Q: We track token use from Claude for M365, but the `office_agent.token.usage` events on our collector arrive empty. How do we get the numbers?**

A collector that receives only some content categories gets that event without its attributes. The same counts are on the `agent.stream` span, which records a model call of the main conversation, as `input_tokens`, `output_tokens`, `cache_read_tokens` and `cache_creation_tokens`. The cache attributes are omitted when the provider doesn't return them.

The counter is emitted as a span event on each `agent.stream` span whose call completes, once per token type with a nonzero count. In full, it carries `token_usage.type` (`input`, `output`, `cacheRead` or `cacheCreation`), `token_usage.model` and `token_usage.token_count`.

Custom OpenTelemetry collectors are available to Claude Enterprise organizations and direct-provider deployments.